Production code that runs tools on Claude's behalf should map tool names to functions through a safer mechanism, for example a dictionary of functions. The Claude Cookbook tool evaluation notebook from September 10, 2025, which uses the `anthropic` Python SDK and `claude-sonnet-4-6`, gives that warning because its own agent loop takes a demonstration-only shortcut. It builds a call string from the requested tool's name, `tool_name`, and the request block `tool_use`, then executes it dynamically with `eval`:

```python
eval(f"{tool_name}(**tool_use.input)")
```